**Q: Questrade MCP server for Claude: which tools cover accounts and holdings?**

Eight of the tools on the Questrade listing in the Claude marketplace deal with accounts and portfolios. The Questrade MCP server connects Claude to a user's Questrade brokerage account, and these are its tools in that area:

- `list_accounts`
- `get_portfolio`
- `get_positions`
- `get_balances`
- `get_balance_sheet`
- `get_balance_sheet_account`
- `get_account_activities`
- `get_order_history`

Seven of the names begin with `get_`, and `list_accounts` is the only one with a `list_` prefix. Note that `get_balance_sheet` and `get_balance_sheet_account` are listed as two separate tools, both distinct from `get_balances`. Reading your portfolio is one of the three activities that the listing says can be done through conversation.